A university's broken-link sweeper produces a blank repair report for some departments, and for others it ignores the severity ratings it visibly worked out earlier.

The sweep is a dynamic workflow run on Claude Managed Agents (beta): the agent writes a workflow of phases, and threads carry it out. The API doesn't return the workflow, so the developer asks the agent to print it once the work is done. This is a paid turn and yields the agent's own copy.

Two structural problems are worth looking for in it. One is a phase that depends on a list that can be empty, such as a repair phase fed by "pages with dead links". The other is a value that one phase returns and no later phase uses or checks, such as a severity rating the report phase never reads.